For a lunchtime demo, an instructor at a coding bootcamp wants students to watch tracing data appear in the terminal while a Ruby flashcard generator calls the Claude API. Projecting one terminal window is all the setup she has time for.

An OpenTelemetry console setup for the Anthropic Ruby SDK does this with two classes, both under `OpenTelemetry::SDK::Trace::Export`. They nest: `ConsoleSpanExporter.new` is the argument to `SimpleSpanProcessor.new`. The processor is then registered with `config.add_span_processor` inside `OpenTelemetry::SDK.configure`.

```ruby
require "anthropic"
require "opentelemetry/sdk"

OpenTelemetry::SDK.configure do |config|
  config.add_span_processor(
    OpenTelemetry::SDK::Trace::Export::SimpleSpanProcessor.new(
      OpenTelemetry::SDK::Trace::Export::ConsoleSpanExporter.new
    )
  )
end

client = Anthropic::Client.new
```

Each span, one recorded operation in a trace, is printed to the console. The `configure` block has to run before the first Anthropic SDK call that the class should see traced.